**Mixing models in one workspace under Legacy ZDR**

An application sends some requests to Claude Fable 5.2 and others to a model with no retention requirement, all from one workspace. The organization has legacy zero data retention (Legacy ZDR) and enables retention there so that Claude Fable 5.2 works. From then on both kinds of request are covered by retention, while the organization's remaining workspaces are unaffected and stay on Legacy ZDR. Had the team picked the default workspace, requests from people who never chose a workspace could be included too. This is how 30-day retention for a workspace is scoped.